**Q: My accountant wants a close packet every month, and I'd love a quick Monday overview too. Does Claude for Small Business have anything for either?**

It has a command for each. `/monday-brief` puts your cash, sales, pipeline, calendar, and the one thing that most needs you onto a single page. `/close-month` reconciles your books against your payment processors and then writes the close packet for your accountant. Both belong to the Claude for Small Business plugin's workflows for running the business, and like every workflow in the plugin, they start in approval mode, where nothing sends, posts, or pays until you say so.